`read:ip_allowlist` and `write:ip_allowlist` are the Enterprise Admin API key scopes for the IP allowlist endpoints of the Admin API, which are in beta. A key with `read:ip_allowlist` can read the organization's IP allowlist. A key with `write:ip_allowlist` can replace the allowlist and can also read it, so this write scope includes read access.